Claude Code GitHub Actions is a GitHub Action that runs Claude Code inside a repository's workflows. Its identifier is `claude-code-action`, and it is hosted at github.com/anthropics/claude-code-action. You configure it with workflow files stored in your repository. Typical uses include turning issues into pull requests, fixing bugs from a comment, and automating recurring tasks.